Developers whose Zoom App must detect breakout rooms, follow room changes and keep state in sync across rooms can find worked examples for all three tasks in one guide. That guide is `breakout-rooms.md`, titled "Breakout Room Integration", and it sits among the examples of the zoom-apps-sdk skill. The skill belongs to the Zoom plugin for Claude, a partner-built plugin published in the GitHub repository anthropics/knowledge-work-plugins.